# Lab exercise: move a Helm MCP tunnel install to a fresh Secret (Claude Enterprise)

**Setup.** Your Claude Enterprise MCP tunnel runs on Helm as `mcp-tunnel`, and you create the Kubernetes Secret for its connect token (the credential that the tunnel client reads) yourself. An Owner has given you a new token, and the old one is still active.

**Task 1: create a second Secret.**

```bash
(
  printf 'Connect token: '; read -rs TOKEN; echo
  [ -n "$TOKEN" ] && printf %s "$TOKEN" |
    kubectl -n mcp-tunnel create secret generic "tunnel-connect-$(date +%Y%m%d%H%M)" \
      --from-file=connect-token=/dev/stdin
)
```

*Expected:* `kubectl` prints a name made of `tunnel-connect-` and a timestamp. If you press Enter without pasting anything, the `[ -n "$TOKEN" ]` test fails and no Secret is created.

**Task 2: repoint the install.** Find `tunnel.connectTokenSecret` in `values.yaml`. Copy the name it holds into your notes, replace it with the name from Task 1, and apply the change.

*Expected:* the old pods all go away and every new pod turns Ready, which for these pods means connected to Anthropic.

**Task 3: verify.**

```bash
kubectl -n mcp-tunnel get pods -l app.kubernetes.io/instance=mcp-tunnel,app.kubernetes.io/component=gateway \
  -o jsonpath='{..env[?(@.name=="TUNNEL_TOKEN")].valueFrom.secretKeyRef.name}'
```

*Expected:* the new name and nothing else. Any other name means you stop here.

**Discussion question.** Why note the old name in Task 2? One reason is recovery. When the new pods don't become Ready, you keep the old token, put the old name back in `tunnel.connectTokenSecret`, and apply that change.